The web search tool and the code execution tool are Claude API server tools, meaning that Anthropic runs them on its infrastructure. Both add usage-based charges on top of the token cost of a request. Web search, for example, charges per search performed. These two are among the server tools with such charges, and each has its own usage rates.